**Q: We're going to defer a fair amount during Claude for Manufacturing setup because half the answers live with other people. How will we know what that costs us?**

A: The gaps list tells you, and the plugin's `onboarding` skill describes it as "the most useful output of this skill". It comes in Step 11, after the plant profile is written. For every item that is still missing, the list states three things: what the item is, which of the plugin's skills are affected, and how each of those skills degrades without it. Claude is told to generate the list from the degradation map in `reference/config-profile.md`. Deferring never blocks setup: the deferred group goes onto this list and the run completes.